**`/config` in Claude Code**

`/config`, also available as `/settings`, opens the Settings interface in Claude Code so you can adjust preferences. Given `key=value` pairs, it sets a setting directly. Running `/config --help` lists the keys that it accepts. One limit applies to the direct form: it can't turn on a setting that needs your confirmation in the panel.

```
/config verbose=true
/config theme=dark
/config model=sonnet
```